**`Missing environment variables: <names>` for a Claude Code plugin's MCP server**

`Missing environment variables: <names>` is one of the errors that can follow the server name in `Invalid MCP server config for "<server>": <error>`. Claude Code shows that message in the **Errors** tab of `/plugin` for an MCP server that a plugin bundles. Set the variables it lists in the shell you start Claude Code from, and then start a new session.